**Our app uses Sign in with Claude. Do we need to care about sign-in connections at all?**

That depends on what you do after login. A sign-in connection, in the Sign in with Claude beta, records a lasting link between your app and a user's Claude account. It concerns you in four cases:

- You store refresh tokens for your users.
- A user asks whether your app is linked to their account.
- You need to end access for one user, for example after a token leaks.
- A refresh that used to work returns an error.

If you need a user's details only at the moment of sign-in, the ordinary sign-in flow is your topic. When an organization linked your app for billing, you're managing linked customers instead.